Sunita runs a game studio's build tooling and sorts Claude Code's commands into three piles: harmless ones should just go, dangerous ones should never run, and borderline ones deserve a human look. A plain yes-or-no check can't express that.

A PreToolUse hook can. This hook is code that Claude Code runs before a tool call, and it returns a decision by printing JSON and exiting zero. The key field is `permissionDecision`, placed inside `hookSpecificOutput`, and its three main values match her piles:

- `allow` lets the call through.
- `deny` stops the call.
- `ask` hands the call back to the user to decide.

A fourth value, `defer`, exists but is rarely needed. It applies only to non-interactive `-p` runs, where a calling process pauses the tool and resumes it later. For her team's interactive sessions, Sunita uses the first three.